**Q: So I've got a long wish list, maybe eight numbers that don't have much to do with each other. A friend said the Small Business plugin's report-builder skill is written to propose breaking that up rather than cramming it all together. True?**

Your friend has it right. The report-builder skill in Anthropic's Small Business plugin follows the rule "One report, one purpose." If an owner describes eight unrelated metrics, the skill's guidance is that this is probably two reports, and it tells Claude to suggest the split rather than build one unreadable pack. The condition is that the metrics are unrelated: the skill's own sample pipeline report holds five metrics in a single report about how the sales pipeline converts and what it is worth.